`CallToolResult` is the standard result shape for a `tools/call` request in the Model Context Protocol (MCP). Under the Tasks extension defined by SEP-2663 (created 2026-04-27), a server that always returns this shape and never elects to create a task remains fully spec-compliant. The obligation falls on clients. Once a client has negotiated the extension, it MUST handle both result shapes for any augmented request: the standard `CallToolResult` and a task response, marked by `resultType: "task"`.